**I edited a message in my Cowork project's chat and got no reply**

*Fixed a typo in a message Claude had already answered. Silence. Is editing supposed to trigger a new response?*

Not always. This applies where an organization deploys Claude Desktop with its own model provider and has turned on the project coordinator. If you edit an already answered message and the edit changes nothing, as with a typo, Claude might not reply again.

A second case also looks like silence. Suppose the message started a thread that is now resolved, and the thread's work was stopped before it was done. Your edit then waits, and it goes to that thread together with the next message there.